# Decision guide: does the Claude Platform Compliance API fit the job?

The Compliance API gives admins of a Claude Platform organization programmatic access to audit logs. The questions below reflect what Anthropic described in its March 30, 2026 announcement.

**Does your compliance team work from manual exports and periodic reviews?** Anthropic says those methods don't scale and are what teams must rely on when they lack programmatic access. It points to regulated industries, such as financial services, healthcare and legal, where it says organizations need detailed records of who accessed what, when, and what changed.

**Do you want organizational audit events?** The API covers them. Its logged activity includes user logins and logouts, updates to account settings, workspace changes, and other organizational audit events.

**Do you want to see what users did with files or skills?** These fall under resource activities, meaning user-driven actions that create or modify resource data. Creating a file, downloading a file and deleting a skill are examples. The category covers actions that may affect data or let resources reach sensitive information, but it leaves out direct interactions with the model.

**Do you want a record of what users asked the model?** The Compliance API does not provide that. It does not log inference activities, such as user interactions with the model or model activities.

**Do you already use the Compliance API for Claude Enterprise?** If so, you can place your Claude API organization under the same parent organization. A single feed then lets you filter activity across both.